Before any work begins, you see Claude's plan. When a step would send, delete or share something, the default behavior is for Claude to ask you first. And while the task runs, you can redirect it whenever you like. These safeguards are how you stay in charge of work that you delegate through Claude Cowork in the Claude desktop app.